Switching a Claude API call from Claude Opus 5.6 to Claude Fable 5.2 without touching anything else moves it from `medium` effort to `high`. The same shift happens when coming from Claude Sonnet 5.6 or Claude Haiku 5.5, since both also start at `medium`. A developer who wants both models compared at one level has to state that level explicitly with the effort parameter, because its default varies by model.